A graduate student using Claude Code in VS Code receives a proposed edit with five changes and likes only three of them. Claude Code 2.1.275 added accept and reject buttons under each change in the extension's proposed-change diff tab, so an edit can be reviewed change by change. He opens the tab, accepts the three he wants and rejects the other two. The same version added two more abilities to the VS Code extension. A saved memory can be viewed, edited and deleted inside the Memory dialog, which helps when one has gone out of date. An attached image can be sent without typing any text, so a plot or screenshot can go as the whole message.